**Questions a maintenance manager might ask about batch mode in breakdown-diagnosis**

*How does batch mode differ from the rest of the skill?*
In Anthropic's Claude for Manufacturing plugin, the breakdown-diagnosis skill normally examines one asset in depth to tell a technician what is wrong with it right now. Batch mode, the bad actor ranking, ranks every asset to show a maintenance manager holding a budget which machines hurt the plant most over time. It is a mode of the skill and not a separate report.

*What data does it require?*
It needs maintenance history for the asset base as a whole. Live history for all assets yields a full ranking. An export also yields a full ranking, with the export's freshness stated. When only some assets are covered, the skill tells Claude to rank those, list the others, and never imply that the uncovered ones are clean.

*What appears for each machine?*
A row gives the asset's name in the plant's own vocabulary (per the `## Plant context` block), total downtime minutes over a stated window, and the failure count for the same window. It also gives MTTR, defined as mean time from down to running again, the most common reason code with its share of events, a recurring theme from close-out notes where the notes support one, and history coverage.

*Can the reason code column always be trusted?*
It cannot. Where many stoppages are coded "Other," the skill holds that the ranking by reason is untrustworthy, and the report says so. Reason code coverage is reported as a finding of its own, and the skill considers that gap worth fixing in itself.